**`import httpx` under `anthropic` 1.x: two possible rewrites**

`import httpx` gets one of two treatments when a module is upgraded to the `anthropic` Python SDK 1.x, whose HTTP layer is the fork `httpx2`. In a module where `httpx` serves the SDK alone, the line becomes an alias and the rest of the file stays the same:

```python
import httpx2 as httpx
```

In a module that also reaches other services through `httpx`, both libraries are imported, and only objects bound for the SDK switch to `httpx2`:

```python
import httpx
import httpx2
```